**Our plugin marketplace lives on GitLab. Is there any way to preview what Claude would make of it without hooking it up?**

Yes, by uploading it as a zip. The Plugins API for Claude Enterprise organizations has two endpoints that report what a synchronization of your marketplace content would do:

- `POST /v1/organizations/plugin_marketplaces/validate_repository` reads a public GitHub repository.
- `POST /v1/organizations/plugin_marketplaces/validate_archive` reads a `.zip` of the marketplace directory that you send.

A GitLab repository is out of reach for `validate_repository`, so pick `validate_archive`. The same choice applies to a private repository or one on any other host. Neither endpoint connects a repository or stores anything, so the check leaves your marketplaces as they were. Connecting the repository is a separate step that you do in claude.ai.